**Giving all self-hosted sessions the same MCP servers**

For every Claude Code session on your self-hosted runners to have a given MCP server, register the server in the Dockerfile that builds the runner image. An entry added at the default local scope never shows up, since it is stored under a per-directory key that the runner leaves out when preparing sessions. User scope is mandatory, so each line carries `--scope user`:

```dockerfile
RUN claude mcp add --scope user --transport http internal http://mcp-gateway.svc.cluster.local:8080
RUN claude mcp add --scope user sidecar -- /usr/local/bin/mcp-sidecar
```

Team and Enterprise plans can use self-hosted environments in public beta.